**Q: I like to know exactly what a plugin exposes before adding it. Which tools does Civic IQ list?**

The Civic IQ listing in the Claude marketplace names 14 tools: `account_details`, `create_alert`, `delete_alert`, `discover_contracts`, `find_nearby_agencies`, `find_vendors`, `get_contacts`, `get_workspace_signals`, `list_alerts`, `list_digest_workspaces`, `search_rfps`, `search_signals`, `search_vendor` and `get_signal`. Civic IQ provides sales intelligence for companies selling to US state and local government, and you use it by asking in plain language inside Claude. The listing says that managing your own alerts is the only thing Civic IQ changes and that everything else is read-only. A Civic IQ account is required, and vendor spend, contracts, nearby agencies, digest workspaces and alerts are part of paid plans.